**Is 28 days a hard limit for Auto's routing requests? And will they show up when we run a data export?**

No on both counts. Routing requests are what Auto, the model router in unified Claude (beta, Enterprise plans), has a Claude model read in order to pick a model. Anthropic normally keeps them for 28 days, but it holds a request longer in three cases: it's flagged for safety, it's under a legal hold, or your agreement with Anthropic sets a longer period.

Data exports don't currently include these requests. They are covered by the same terms that apply to your chats.